**Q: My agents run long jobs, and plain request/response feels too limiting. Is anyone on the MCP side working on that?**

Yes. Agentic Messaging Primitives is the first priority area in the Model Context Protocol (MCP) roadmap updated 2026-11-16. It covers the messaging patterns that agentic workloads need beyond request and response: work that runs for minutes, servers that push, results that stream, and a way to steer work mid-flight. The Core Maintainers responsible are Caitie McCaffrey, Clare Liguori and Peter Alexander, who can be reached on Discord by anyone interested in contributing. Two deliverables are prioritized for this roadmap period, server-initiated events and a composition review, though the roadmap makes no firm commitments.